**Does the Zoom plugin for Claude have anything on managing webinars from code?**

Yes. The partner-built Zoom plugin in the anthropics/knowledge-work-plugins GitHub repository includes a reference titled "REST API - Webinars" inside its rest-api skill, at `partner-built/zoom-plugin/skills/rest-api/references/webinars.md`. It covers the Zoom endpoints for creating and managing webinars programmatically: creating, getting, updating and deleting a webinar, listing registrants and adding a registrant. The same file lists the webinar type values and the required scopes, and it links to Zoom's own API reference at https://developers.zoom.us/docs/api/rest/reference/zoom-api/methods/#tag/Webinars.